Jun inherited an invoice-processing service from a colleague who left. It sends Claude a schema so that replies come back in a fixed shape, and Jun is auditing the code for anything likely to stop working later.

One item to fix is the top-level `output_format` body parameter of the beta Claude Messages API (`POST /v1/messages`). It takes a schema, a `BetaJSONOutputFormat` object or null, that specifies Claude's output format for structured outputs. The parameter is deprecated and will be removed in a future release.

Its replacement is `output_config.format`: the `format` field inside `output_config`, the optional body parameter that holds configuration options for the model's output. Jun should search the service for `output_format`, set the output format through `output_config.format` in those requests, and use `output_config.format` in any new code.